After months of letting anyone post workflows company-wide, Beatriz added an approval step at her travel company. A week later she is puzzled to see the old, never-checked workflows still available. This is how Publishing behaves in Claude Enterprise. Publishing controls member submissions of skills (packaged workflows Claude loads when needed) and plugins to the organization library, and a stricter value, such as moving from "Open" to "Requires review", does not remove anything already published. Existing items stay in the library until an Owner removes them. Beatriz's next step is to review the skills in heavy use against the new rule and have any that fall short removed. She should be sure about each one, because removing a skill from the library permanently deletes it and all its versions for everyone.